**What the Java version changes for async calls in the Anthropic Java SDK**

The Anthropic Java SDK runs on Java 8 or later, but two async behaviors depend on the runtime version.

| Runtime | Does canceling a call's future abort the HTTP request and stop retries? | Executor for blocking callbacks |
| --- | --- | --- |
| Java 8 | Not promised; this needs Java 9 or later | `Executors.newCachedThreadPool()` |
| Java 9 to 20 | Yes | `Executors.newCachedThreadPool()` |
| Java 21 or later | Yes | `Executors.newVirtualThreadPerTaskExecutor()` |

The last column concerns the completion executor, which starts a client's async requests, processes the responses and runs callbacks chained with methods like `thenApply`. Its default form tops out at 64 threads. Callbacks that block, such as database queries, can keep all 64 busy. From then on, work runs on whichever thread submits it, which can block the thread that made the call or a thread of the HTTP client.

A custom executor avoids this. It is passed with the `completionExecutor` builder method, which is available in the latest version of the Java SDK. For a runtime older than Java 21, where virtual threads do not exist:

```java
AnthropicClientAsync client = AnthropicOkHttpClientAsync.builder()
    .fromEnv()
    .completionExecutor(Executors.newCachedThreadPool())
    .build();
```

After an upgrade to Java 21, the argument can become `Executors.newVirtualThreadPerTaskExecutor()`.

One rule applies on every version. If the executor supplied is an `ExecutorService`, closing the client shuts it down, so it should serve no other client and no other part of the application. Outstanding async calls need to finish before the close; otherwise a call can fail with `RejectedExecutionException`.